**Q: I'm setting up Claude Desktop for our team's Anthropic-managed Claude service on Google Cloud, and it needs a Claude workspace ID. Where do I get that? I can't even open the Claude Console.**

The ID is in the Claude Console. For Claude Models on Google Cloud (Anthropic managed), you open the Claude Console from Google Cloud and go to **Settings > Workspaces**. The ID identifies the workspace that Claude Desktop on 3P, the app configured for third-party inference, connects to.

Opening the Claude Console takes a role such as `roles/claude.admin`. If you don't hold a role like that, ask someone who does to look up the ID and send it to you. Connecting Claude Desktop is a separate matter and calls for the `roles/claude.user` role on the project.